**Q: What should I put in the instructions of a Claude project for variance review so it doesn't make up numbers?**

Restrict the sources, define your rules, and set limits. Here is an example to adapt to your team:

```
Use only numbers from the files in this project or from our connected
ledger, and give the export row or account for each figure. A variance
is material when it is over 10% or $10,000. A positive variance on an
expense line is unfavorable. Follow the order in commentary-template.docx.

If something you need isn't available, say so instead of estimating.
Do not post anything to the ledger, and do not give tax or audit advice.
```

The citations make each figure traceable. The threshold and sign convention are sample values, so change them, and the template name, to match yours.